"The simplest thing that works well" is the standard to set when Claude Fable 5 writes code at higher effort, where it can tidy or refactor without being asked. Under that standard, features, refactors and abstractions stay within what the task requires. Fixing a bug calls for no cleanup nearby, and a helper is usually unnecessary for a one-shot operation. Premature abstraction, half-finished implementations and designs for hypothetical future requirements are ruled out too. A scope-limiting prompt states all of this.